Every so often, Ruben's expense agent ends with a vague paragraph that neither approves nor flags anything. In his OpenAI Agents SDK version, `@output_guardrail` caught that. While porting to the Python Claude Agent SDK, he searches the hooks for one that can swap the answer out.

No hook is a clean equivalent. `Stop` looks promising because it fires after the response completes, but it does not rewrite output. The replacement is a plain function applied to `ResultMessage.result`, the final answer, after the loop ends:

```python
def has_decision_check(result: str) -> tuple[bool, str | None]:
    if re.search(r"\b(approv|flag|review)", result, re.IGNORECASE):
        return True, None
    return False, "I couldn't reach a clear approve/flag decision. Please resubmit."

final = messages[-1].result
ok, override = has_decision_check(final or "")
```

`messages` holds the events collected from `receive_response()`. When `ok` is false, Ruben shows `override`. The stem match is deliberately permissive, so he should tighten it for production.